The point of a multimodel strategy on Claude Platform is where the tokens get billed. Such a strategy pairs a lower-cost Claude model with a frontier model, and the work is divided so that the majority of tokens are charged at the cheaper model's rate. The frontier model stays in the system, but it accounts for the smaller share of token usage. The two common patterns, executor with advisor and orchestrator with workers, are both ways of reaching this cost outcome.